A front-end developer named Tomasz is about to ask Claude Code for an interactive page for tuning a pricing card, and he wants to know where things will sit on the screen before he shows it to his team.

The design-playground template answers this. It belongs to the playground skill in the Playground plugin, in the GitHub repository anthropics/claude-plugins-official, which produces single-file HTML explorers called playgrounds. The template puts the controls on the left, grouped by Spacing, Color, Typography, Shadow/Border and Interaction. The upper right holds a live preview of the component or layout, rendered either in a mock page or in an isolated card. Below the preview is the prompt output with a "Copy Prompt" button. Tomasz would adjust the controls on the left, watch the pricing card change on the right, and then copy the generated prompt back into Claude.